**Is it still a beta?**

A freelance web developer is deciding which tools to rely on for client work over the coming year. She avoids features that carry a beta label, and she remembers that one of them let an outside server hand Claude its instructions for a job as well as its tools. She wants to know whether that label still applies.

It does not. A Claude changelog entry titled "Skills from MCP servers are now generally available" announced the change and put it this way: "Skills over MCP is out of beta." Skills are the instructions for doing a task well, and with this feature an MCP server delivers them to Claude alongside its tools. General availability did not mean the same default everywhere. The entry said the feature was on by default for Pro, Max, and Ultra plans and off by default for Team and Enterprise plans.